**Q: What does the summary-indexed vector store in Anthropic's RAG example actually write to disk, and how does it read it back?**

It writes one pickle file. In the Claude Cookbook retrieval augmented generation (RAG) guide, published July 2, 2024, the Python method `SummaryIndexedVectorDB.save_db()` makes sure the directory exists, then pickles a dict holding the embeddings, the chunk metadata and the query cache. The cache, which maps query text to embeddings, is serialized to JSON first.

```python
data = {
    "embeddings": self.embeddings,
    "metadata": self.metadata,
    "query_cache": json.dumps(self.query_cache),
}
os.makedirs(os.path.dirname(self.db_path), exist_ok=True)
with open(self.db_path, "wb") as file:
    pickle.dump(data, file)
```

`load_db()` reverses this: `pickle.load(file)` restores the dict, and `json.loads(data["query_cache"])` turns the cache back into a Python dict.